A ride-along photography marketplace runs on two clouds, and its engineer has three existing encryption keys he could reuse with the company's Claude workspace: one in Google Cloud KMS, one multi-region AWS KMS key, and one single-region AWS KMS key.

The feature is customer-managed encryption keys (CMEK), and on Claude Platform on AWS it works with AWS KMS keys only. Google Cloud KMS and Azure Key Vault keys cannot be registered, which rules out the first. The key must be single-region, which rules out the second.

The third qualifies only if it is in the same AWS account and the same region as the workspace it is attached to. Otherwise the engineer creates a new single-region KMS key in the workspace's account and region. Its key policy must also grant access to the `aws-external-anthropic.amazonaws.com` service principal.